**How should I word a single finding when auditing someone's eval for a Claude-based app?**

Give it three parts: what you observed, why it might matter, and one concrete change. Phrase it as an observation or suggestion, with openers such as "something worth looking at is...", "you might consider...", or "one thing that can cause trouble here is...", in preference to "this is wrong." Then leave the decision to the eval's owner.

For example: "I noticed the train split was picked from the lowest-scoring cases. Those cases can improve on a re-run by chance alone, so you might consider re-drawing the split at random." That finding names the observation, the risk and a fix, and the owner can still accept or decline it.